A backend engineer at a property management software firm has an agreed tracking plan on his desk. What remains is to learn how his analytics vendor's library should be used and to write the code that sends the events.

The final two skills in the initial lifecycle of the Product Tracking Skills plugin, from the Claude plugin marketplace, handle these two jobs. First, /product-tracking-generate-implementation-guide provides SDK-specific patterns, meaning patterns for the software development kit of a particular analytics platform. Then /product-tracking-implement-tracking generates three kinds of output: typed wrapper functions, identity management and integration code ready for the codebase. Both skills come after /product-tracking-design-tracking-plan in the lifecycle, so he runs the guide skill first and the implementation skill last.